**A child span that can outlast its turn**

In OpenTelemetry traces of Managed Agents sessions, a turn's span may end while one of its child spans is still running. This can happen with outcome evaluation: the Claude API attaches each evaluation iteration to the `anthropic.session.turn` span that began it, whether or not the turn ends first. The span in question is `anthropic.session.outcome_evaluation`, an `INTERNAL` span that the API emits and that never has children of its own.